A donor-letter drafting app has matched one of its client organizations against Anthropic's eligibility list and stored "yes" in its own database. Anthropic still hasn't been told.

To offer zero data retention (ZDR), the company marks the end customer on their user profile with `POST /v1/user_profiles/{id}`. In `policy_attestations`, it sets the `efs_edc_20261119` key to a `list` value with the ID of the list version that it matched against. Other keys in `policy_attestations` stay as they are. The call needs the `platform-efs-attestation-2026-11-05` beta. In Python:

```python
import anthropic

client = anthropic.Anthropic()

profile = client.beta.user_profiles.update(
    "uprof_011CZkZCu8hGbp5mYRQgUmz9",
    policy_attestations={
        "efs_edc_20261119": {
            "type": "list",
            "eligibility_list_id": "elst_011CZkZEw1jJdr7oATSiWoB2",
        },
    },
    betas=["platform-efs-attestation-2026-11-05"],
)
```

Both IDs are samples to replace. If the `elst_` ID isn't a published version, or the version was retired, the update returns `400`. After a retirement, the app matches the client against the newest version and uses that ID.